**Programmatic check versus LLM grader: the order of preference**

A programmatic check is grading performed by code, and it ranks ahead of an LLM grader in an eval of a Claude-powered application wherever such a check exists. The preference follows from the weaknesses of model-based grading, which can be gamed and can fixate on surface features. LLM graders remain convenient and usually reasonable, so they are still an option where no programmatic check exists.